`command-exempt` is an input of the `validate-plugins` action in anthropics/claude-plugins-community, empty by default. It names plugins allowed to use a command source, written as follows:

```json
{"source":"command"}
```

Listed names skip invariant I5 (the SHA pin requirement) and step 30 (the external clone check). Their `source.command` must consist of plain space-separated words made of `[A-Za-z0-9._/=:-]`, under invariant I9. Command sources for plugins that are not on the list still fail.